A freelance developer has set up a desktop alert for Claude Code and wants it to fire only for certain kinds of events. She needs to know which kinds she can pick from.

Claude Code's Notification hooks run commands when Claude Code sends a notification, and a matcher filters them by notification type. The hooks reference of the claude-automation-recommender skill, part of the claude-code-setup plugin in the anthropics/claude-plugins-official repository, lists four matchers: `permission_prompt`, `idle_prompt`, `auth_success` and `elicitation_dialog`. They cover tool permission requests, waiting for input, successful authentication and MCP tools needing input. She picks one and puts it in the `matcher` field in `.claude/settings.json`:

```json
{
  "hooks": {
    "Notification": [
      {
        "matcher": "permission_prompt",
        "hooks": [
          {
            "type": "command",
            "command": "afplay /System/Library/Sounds/Ping.aiff"
          }
        ]
      }
    ]
  }
}
```